Students populate the diagram themselves instead of labeling a finished one; they write observations into a table whose headers and units are already printed; they follow prompts like "Draw what you see. Label any changes. Circle anything unexpected." These are the partial model template, guided data table and structured observation sheet, and the table is for observations rather than interpretation. Together with header-level word banks or short glossaries that give everyday-language definitions, they are among the below-level supports approved by the science reference of Anthropic's `k12-lesson-differentiation` skill.